`BetaAPIKeyType` describes the type of an API key in the Claude API's beta organization API, whose API key endpoints sit under `/v1/organizations/api_keys`. It takes one of four values: `"legacy_admin"`, `"legacy_workspace"`, `"service_account"` or `"user"`. Two of the four values begin with the prefix `legacy_`, and the other two do not.

```
BetaAPIKeyType = "legacy_admin" or "legacy_workspace" or "service_account" or "user"
```